**My manager asked what numbers the trade study skill is tied to. I told her it was design decisions per quarter and cycle time. Did I get that right?**

You did. The trade-study-report skill in Anthropic's Claude for Manufacturing plugin names two metrics: design decisions per quarter and design cycle time. Note that the second is specifically design cycle time. The skill turns a filled-in trade study matrix and its analysis results into a scored comparison and a decision memo. By its own description, an engineer runs the simulations and then loses a day or more turning the results into a document, and the skill takes over that assembly work.